Replaying a past session of the computer-use-best-practices agent is possible because the program keeps a record of all that it sent and received. The macOS quickstart, part of Anthropic's claude-quickstarts repository, saves the exchange as a JSONL transcript alongside the screenshots in JPEG format, and its trajectory viewer can display them afterwards. Each run's files go into a timestamped folder, `runs/<timestamp>/`.